**Claude for Desktop as a test host for a local MCP server**

Claude for Desktop is an existing MCP host, an application that a Model Context Protocol (MCP) server can be connected to, and it can be used to test a server you built locally, such as the Spring AI Java weather server. It must be installed first, and the latest version is available at https://claude.ai/download. Anyone who already has the app should make sure it is updated to the latest version before testing.